**Remote session and Security posture endpoints: extra limits**

The remote session endpoints of the Claude Compliance API, which cover sessions that run in the cloud, carry a second request budget on top of the shared 600 requests per minute. Their list, `GET /v1/compliance/apps/sessions/remote`, also has a lower limit when called with `order_by=updated_at`. The Security posture endpoint has a lower limit of its own. Each of these limits applies per parent organization, and exhausting any one of them produces a 429.